Lucía has created a vault, the per-user credential container in Claude Managed Agents, and holds a customer's GitHub token. She cannot see how the system would know that this token belongs to GitHub and not to some other service the agent calls.

The link is made by the credential itself. Credentials live under a vault, and each one pairs an MCP (Model Context Protocol) server URL with the token the agent uses when calling that server. Both halves appear together in the Python SDK's `auth` argument:

```python
auth={
    "type": "static_bearer",
    "mcp_server_url": "https://api.githubcopilot.com/mcp/",
    "token": GH_TOKEN,
}
```

Lucía passes this to `client.beta.vaults.credentials.create` along with `vault_id=vault.id`, which places the credential under the customer's vault. `GH_TOKEN` holds the GitHub token. When a session references that vault, the API looks up the matching MCP server URL on every tool call.